**Q: I've been asked to show that our modernized service behaves like the old one, and I'm not sure what evidence counts. What would you compare?**

Three conditions in Anthropic's guide "How to prepare for AI-driven code modernization projects" (September 23, 2026) address this, and each can go into the certificate, the set of conditions every change must meet. First, the current and target versions produce the same output from the same input, where that input can be live, recorded, or Claude-generated. Second, persisted state and wire formats round-trip between the current and target versions. Third, changes run in staging for an agreed period with no regressions in error rates, latency, or alerts. Which of these you include depends on the target, meaning the end state your modernization is aiming for.